**Detecting `refusal` in Python**

The string `refusal` in a response's `stop_reason` field is how the Claude Messages API reports that Claude declined to generate a response. Safety classifiers deliver it with a normal HTTP 200 status, so error handling never sees it. With the Anthropic Python SDK, compare the field directly:

```python
client = anthropic.Anthropic()
response = client.messages.create(
    model="claude-opus-5-6",
    max_tokens=1024,
    messages=[{"role": "user", "content": "[Unsafe request]"}],
)

if response.stop_reason == "refusal":
    print("Claude was unable to process this request")
```